An online shop's support agent starts with order-lookup tools and gains a refund tool once the order has been found. The code does this by rebuilding the `tools` list between requests, which worked until the move to Claude Opus 5.6.

On Claude Opus 5.6, `tools` is part of what the prefix check covers. When a thinking block is sent back, the API verifies that the `system` prompt, `tools` and earlier messages haven't changed, and by default a mismatch returns a "bound to a different conversation" 400 error. Inserting the refund tool into the list is such a change.

The append-only alternative is in beta: add or remove tools in a system message, and send the beta header for the platform in use. The shop leaves `tools` as it was and introduces the refund tool in an appended system message. This pattern also preserves prompt cache hits.